# How to build a calculator tool from plain JSON Schema

These steps use the Anthropic TypeScript SDK's beta helpers to give `claude-sonnet-5-6` an arithmetic tool whose input is described in JSON Schema. The variable `anthropic` is the SDK client.

**1. Define the tool with `betaTool`.** Import it from `@anthropic-ai/sdk/helpers/beta/json-schema` and write the JSON Schema as `inputSchema`. You do not declare a type for `input`, because `betaTool` infers it from the schema.

**2. Add any further definition fields beside the core four.** Beyond `name`, `inputSchema`, `description` and `run`, the helper takes all remaining fields of the tool definition. Spell them as the API does, for example `cache_control` with its underscore, since they are sent unchanged. `strict: true` is passed the same way, and `betaZodTool` and `betaStandardSchemaTool` behave alike.

```ts
import { betaTool } from '@anthropic-ai/sdk/helpers/beta/json-schema';

const addTool = betaTool({
  name: 'add',
  inputSchema: {
    type: 'object',
    properties: {
      a: { type: 'number' },
      b: { type: 'number' },
    },
    required: ['a', 'b'],
  },
  description: 'Add two numbers',
  cache_control: { type: 'ephemeral' },
  run: (input) => String(input.a + input.b),
});
```

**3. Hand the tool to the tool runner and bound the loop.** The runner executes tool calls until the conversation finishes. It places no limit on tool execution iterations by default, so set `max_iterations` when you want a maximum.

```ts
const finalMessage = await anthropic.beta.messages.toolRunner({
  model: 'claude-sonnet-5-6',
  max_tokens: 1000,
  max_iterations: 5,
  messages: [{ role: 'user', content: 'Add 17 and 25, then add 8.' }],
  tools: [addTool],
});
```

**4. Mind the different placement for MCP and memory tools.** If you later build tools with `mcpTool`, `mcpTools` or `betaMemoryTool`, pass the extra definition fields as the final argument of the helper call.